KIM is Masnet's document assistant, and it answers with citations. In the Masnet plugin for Claude, which covers Chile's public procurement, the masnet-bases-y-kim skill is the one that asks KIM questions. That same skill reads what a tender's bases (tender documents), annexes and forum require.